`generated_files` is the array in a Compliance API chat message whose IDs go to the generated-file download and metadata endpoints. A release note of December 28, 2026 reported that these endpoints accept all of them. Until December 11, 2026, a bug rejected IDs beginning with `claude_file_`, returning a 400 `Invalid claude_gen_file_id format` error, so exports could miss files. Retry any IDs that got the error; if you didn't keep them, export the chats again and download what is missing. Integrations sending these IDs need no change.